When a plant has left a setting unconfigured, each of the twelve skills in the Claude for Manufacturing plugin is supposed to state the resulting limit and never guess. The expected behaviour is written down item by item, together with the skills that read each item, and onboarding turns it into the gaps list it hands back at step 11. The plant's profile records every one of these values even if a particular run never uses it. The table holding all of this, in the onboarding skill's config profile file, is called the degradation map.